Hana runs a small bakery chain and wrote an agent with six short tools for orders, stock and shift swaps. She wants quick replies and notices an extra step before the agent first uses a tool.

That step comes from tool search in the Claude Agent SDK, which is on by default and loads tool definitions only when the agent looks for them. Each search adds one extra round-trip. For a large tool set, the smaller context on every turn offsets that cost. With fewer than about 10 tools whose definitions fit comfortably in the context window, loading everything upfront is typically faster.

Hana's six tools fall in that range, so she turns tool search off in the Python SDK:

```python
options = ClaudeAgentOptions(
    env={"ENABLE_TOOL_SEARCH": "false"},
)
```

All tool definitions then load into context on every turn.